An agent drafting a report in Claude Managed Agents stops before the report is done, and its session is now idle. One cause that fits this picture is a refusal, the outcome when a safety classifier declines: it brings the current turn to an end and idles the session. To confirm, inspect the `session.status_idle` event and look for `refusal` in `stop_reason.type` and in `stop_details.type`. Finding it in just one of them is enough.